In the asset-comps workflow of the `anthropics/life-sciences` repository, two of the frameworks for a drug's competitive map are "By Patient Segment" and "By Mechanism Class". The first divides the map into groups such as EGFR-mutant, ALK-positive or KRAS G12C, and it suits oncology with biomarkers because competition occurs within segments. The second sorts programs into classes such as small molecule, mAb (monoclonal antibody) or gene therapy. It suits rare diseases with multiple approaches, letting the map compare those approaches to the same endpoint.